An on-call engineer at a small game studio scheduled a weekday error summary, checked his email at nine, and found nothing. He wants the summary to appear where his team already talks.

He is running the Sentry triage quickstart from `anthropics/claude-quickstarts` (`managed-agents/sentry`), a scheduled Claude Managed Agent that writes a one-page `TRIAGE_REPORT.md`. That report lands in the session's files, not in an inbox: the agent writes it to `/mnt/session/outputs/`, which the Files API captures automatically.

For delivery, the quickstart's production notes give three steps. Register a webhook for the `session.status_idled` event, download the report, and post it to Slack. The download step should allow for a short delay, because file indexing can lag 1-3 seconds after the session goes idle. The quickstart's `run_now.py` handles this by retrying an empty file list a few times.